Having moved the team's Anthropic key out of the workflow file, a release manager looks at what remains: an access token and another credential for a deployment step. Do those need the same treatment, or was the warning only about the one key?

The README of the Claude Code Base Action (`anthropics/claude-code-base-action`), the GitHub Action for running Claude Code in workflows, says the rule of using GitHub Actions secrets covers all sensitive values, including API keys, access tokens, and credentials. Each one is stored as a repository secret and referenced by name, the way the key is:

```yaml
anthropic_api_key: ${{ secrets.ANTHROPIC_API_KEY }}
```

The README adds a second recommendation: always use short-lived tokens when possible. The release manager moves both remaining values into secrets and, wherever a short-lived token is available, chooses it.